**Q: The payout went through while the approval request was still sitting in our finance lead's inbox. Shouldn't the agent have paused? We use Claude Managed Agents with async tools.**

**A:** It doesn't pause. In a Managed Agents session with async tools (Managed Agents is in beta, header `managed-agents-2026-04-01`), the agent calls its tools from scripts, and it keeps working while one of those calls waits on you. Asking a person for approval is one such waiting call. If nothing else holds the risky step back, the money can go out before anyone answers. Protect the step directly: set `always_ask` on the tool that performs the payout, or check the approval in your own code that performs it.